A developer at a stamping plant is connecting an in-house scheduling system to the plant's reporting workflow and wants to know what shape her data must end up in. The answer is the consolidated dataset contract, at contract version 6, in the claude-for-manufacturing plugin (GitHub repository anthropics/claude-plugins-official). A contract there is a file defining the shape one skill emits and another consumes. This one describes the working file that `data-consolidate` emits, and it is the mapping target for `custom-connector`, so it tells her what to map onto. Every data-dependent skill reads that file as its default source, though not its only one. It appears at step 2 of chain 1, RFQ to quote, and step 1 of chain 3, Morning plant pulse. The contract names the tabs and columns so that a producer and a consumer cannot invent two different shapes.